The `bar-prep-questions` skill, in the Law Student plugin of Anthropic's claude-for-legal repository, uses Contracts to show why a divergence tag covering a whole subject misleads. Such a tag would read "[CA does not materially diverge on this subject]". Contracts contains rules where California diverges, namely CA statute of frauds carve-outs and CA-specific consumer contract rules. It also contains rules where California does not, such as UCC § 2-207 and Restatement § 71 consideration. One tag on all of them hides the real differences.